**Q: As a statistician, I want to know whether Anthropic's clinical trial protocol skill ships any actual code for working out sample size.**

It does. The clinical-trial-protocol-skill in the anthropics/healthcare repository includes a utility script, `scripts/sample_size_calculator.py`, which performs statistical power analysis. The skill lists it this way:

```
scripts/
└── sample_size_calculator.py   # Statistical power analysis (validated)
```

"Validated" is the skill's own description of the script. Among the skill's saved working files, `02_sample_size_calculation.json` in the `waypoints/` directory holds the statistical sample size calculation. The README still warns that generated protocols do not substitute for professional biostatistician review.